Lucía is adding typed definitions to a school district's enrollment automation. She needs separate settings for keyboard entry, pauses, close-up captures and triple clicks, and she is looking for the type that describes each.

The Claude API beta Messages reference gives individual computer toolset tools their own config override objects, named after the tool:

- `BetaComputerTripleClickConfig` holds the overrides for `triple_click`.
- `BetaComputerTypeConfig` holds those for `type`.
- `BetaComputerWaitConfig` belongs to `wait`.
- `BetaComputerZoomConfig` belongs to `zoom`.

These differ from the input types. `BetaComputerWaitInput`, for instance, describes a single call and carries its `duration` in seconds, whereas `BetaComputerWaitConfig` holds `wait`'s config overrides. The configuration for the whole `computer_toolset_20260801` toolset is `BetaComputerToolsetConfigs`, which has one optional field per member tool, keyed by name, with defaults applying for any member whose key is absent.